**My logging hook shows Claude Code loading the same CLAUDE.md a second time in a long session. How do I tell why a file was loaded?**

Check `load_reason` in the input of your `InstructionsLoaded` hook, the event that fires when an instruction file enters context. The field states why the file was loaded and takes one of five values: `"session_start"`, `"nested_traversal"`, `"path_glob_match"`, `"include"`, or `"compact"`. A repeat load like yours may carry `"compact"`, which fires when instruction files are re-loaded after a compaction event. The hook's matcher runs against this same field, so you can also use these values to choose which loads reach your hook.